Auction houses using a lot-description tool keep asking how heavily they've used it. The developer answers by opening the User profiles page in the Claude Console and reading off numbers, and now wants a server to do that work.

For an app on Linked billing, where customers' Claude organizations can pay for requests (Claude Platform OAuth, beta), the back-end route is the Usage and Cost Analytics API. It reports usage for each user profile, the record the app created in its organization to link a customer. Call it with an Admin API credential, such as an Admin API key or an OAuth access token with `org:admin`.

Its counting matches the Console's: requests the app's maker pays for and requests the auction house pays for are both included. An auction house that covers its own bill therefore still shows up in the reported usage.